**Beginner question. A sample sets `thinking.display` to `"updates"`. Can I copy that line into my Claude request as it stands?**

Only together with its beta. Add `thinking-display-updates-2026-08-18`, passed the way your platform takes beta values. Without it, the request is rejected because `"updates"` counts as an unknown `display` value.

Next, confirm the model. `thinking.display: "updates"` works on Claude Fable 5.2, Mythos 5.2, Fable 5.1, Mythos 5.1, Fable 5, Opus 5.6, Opus 5.5, Sonnet 5.6 and Sonnet 5.5 (with adaptive thinking). As for platforms, the setting is in beta on the Claude API, Claude Platform on AWS, Amazon Bedrock, Google Cloud Vertex AI and Microsoft Foundry.